**Q: When can a Claude API cost change be called "applied and measured"? I merged it and the bill went down.**

A lower bill doesn't earn that tag on its own. In the Claude API cost-optimization workflow, a lever is applied and measured only where the user approved the measurement runs. Its result has two parts: expected versus measured cost per task, and a statement of whether the pass rate held.

Both parts matter because spend is judged per completed task rather than per token. A cheaper setup that fails still bills its tokens, then the retry, then whatever the failure costs downstream. Levers without approved runs remain proposals that carry their expected savings and published quality cost.